**`summary.json` and its `suspicious` string**

`summary.json` is written for each round of a `/claude-api hillclimb` run, the workflow that tunes a Claude-powered app against a fixed eval. It can hold a `suspicious` entry: a single line of text stating a concern, such as a model-as-judge score that rose more than the round's change could plausibly account for. Storing the line there ties the concern to that round's variant. In the full report viewer it appears as a warning badge.

```json
{ "suspicious": "Judge score rose far more than this small edit explains" }
```